Where a workspace's retained inference data and transcript copies are kept, and whether Anthropic's human review applies to it, can be configured in the public beta Anthropic Terraform provider. The setting depends on the beta value `efs-2026-10-01` being present in the resource's `betas` list. If it is missing, Terraform does not read any value for the setting, and an apply that tries to set it fails. The argument is `inference_data_privacy`, found on the `anthropic_beta_workspace` resource.